A university lecturer is preparing a class on large code migrations and needs a real case with a named speaker, a stated target language and a stated tool. Code w/ Claude 2026 Tokyo supplies one in its session on rewriting Bun in Rust.

The speaker was Jarred Sumner, who created Bun. His team rewrote Bun to Rust, and the tool they used was Claude Code, specifically its dynamic workflows. Sumner's session walked through both the reasons for the rewrite and the way the team carried it out. For the class notes, the lecturer can record the case this way: the project was Bun, the target language was Rust, the approach was dynamic workflows in Claude Code, and the account came from Bun's creator at the 2026 Tokyo event.